An indie game studio builds a quest-dialogue agent entirely from the terminal. The backend programmer assumes that he will have to recreate it in application code before the game server can use it, while the writer only wants to try it from her shell.

One agent serves both. It was created with `ant apply`, the `ant` CLI command (version 1.30.0 or later) that turns repository files into Claude API resources:

```bash
ant apply agents/quest-dialogue.md
```

An applied agent runs in a Claude Managed Agents session, and a session can be started from the `ant` CLI or from a Claude SDK. The writer starts hers on the command line. The programmer starts his through an SDK in the server, with no second copy of the agent. Both can find the agent's ID in the committed `claude-lock.json`, which records the ID of the resource that each file created.